**`advisor-tool-2026-03-01` in a Messages API call**

The value `advisor-tool-2026-03-01` names the beta header that must accompany any Messages API request using Claude Platform's advisor tool. The advisor tool has beta status on that API. It lets a lower-cost executor model consult a higher-intelligence advisor model mid-generation. Keep the header apart from the similarly dated tool type: `advisor_20260301` goes in the request's `tools`, whereas `advisor-tool-2026-03-01` is sent as the beta header.